The `start` skill of Anthropic's productivity plugin finishes with a results report that Claude gives the user, where each X is replaced by a count:

```
Productivity system ready:
- Tasks: TASKS.md (X items)
- Memory: X people, X terms, X projects
- Dashboard: open in browser

Use /productivity:update to keep things current (add --comprehensive for a deep scan).
```

The report covers the task list, the contents of memory and the dashboard.